**The variable is called `AZURE_FEDERATED_TOKEN_FILE`, so that's a Microsoft Entra token, right? I planned to have my Python token provider just read the file.**

The name misleads. In an Azure Kubernetes Service (AKS) pod, that file contains a Kubernetes service account token signed by the cluster's OIDC issuer. Microsoft Entra did not issue it.

If you authenticate to the Claude API through Entra with Workload Identity Federation, add a hop. Redeem the file's token with a federated `client_credentials` grant at:

```text
https://login.microsoftonline.com/<TENANT_ID>/oauth2/v2.0/token
```

Entra returns an access token, and that is the identity token for the Anthropic SDK. In the Python SDK, the function you pass as `identity_token_provider` to `WorkloadIdentityCredentials` should return it. Presenting the file's token directly is a separate setup, in which Anthropic trusts the cluster's OIDC issuer rather than your tenant.